Before each follow-up question, a home-renovation estimator predicts the cost of the next call by measuring the history it has stored, including the three-line recaps of Claude's earlier reasoning. Its predictions run low.

Those recaps are summaries of thinking, the reasoning Claude does before answering. On the Claude API, a thinking block from an earlier turn that stays in the context is billed as input at the length of the full thinking. The short summary isn't what is measured. A better predictor records `usage.output_tokens_details.thinking_tokens` from each response and uses that count for the carried-over block.

The model matters as well, because models differ in whether they keep earlier thinking blocks. The "Blocks kept by model" list under Thinking context and caching shows which ones do. A block that the API strips or drops costs nothing, so the estimator should count only blocks that remain.